**Telling built-in commands from bundled skills in Claude Code**

Slash entries that ship with Claude Code are not all of one kind. Some are built-in commands, and others are skills packaged together with the CLI, known as bundled skills. The bundled skills include `/simplify` and `/loop`. On the built-in side, two examples are `/btw` and `/color`. To see what a particular session offers, a user can run `/help`.